**PDB 4ZQK and 5IUS as positive controls in binder-gauntlet**

PDB 4ZQK and PDB 5IUS supply the two PD-1-based positive controls in the public reference panel of the binder-gauntlet sample (repository anthropics/life-sciences), whose target is human PD-L1. The PD-1 chain of 4ZQK provides the human PD-1 ectodomain, the natural partner of PD-L1. The PD-1-variant chain of 5IUS provides an engineered high-affinity PD-1 variant, which the panel lists as "far tighter" than the natural partner.